Couples using a wedding seating planner complain that the chat panel freezes whenever Claude checks the guest list. The TypeScript developer wants replies to appear progressively, and also wants a complete copy of every reply to save with the plan.

The app already uses the TypeScript SDK's tool runner, a beta helper that calls tools on Claude's behalf and handles the request/response cycle. Adding `stream: true` to `client.beta.messages.toolRunner({...})` changes what it yields: each iteration delivers a `BetaMessageStream` for one turn. Its events can feed the panel, and `await messageStream.finalMessage()` returns the accumulated message for that turn, ready to save.

```typescript
const client = new Anthropic();
// guestListTool is defined with the SDK's tool helpers
const runner = client.beta.messages.toolRunner({
  model: "claude-opus-5-6",
  max_tokens: 1024,
  messages: [{ role: "user", content: "Who is seated at table 4?" }],
  tools: [guestListTool],
  stream: true
});

for await (const messageStream of runner) {
  for await (const event of messageStream) {
    console.log("event:", event);
  }
  console.log("saved:", await messageStream.finalMessage());
}
```